**Annotation helper APIs in the Zoom React Native Video SDK**

The annotation helper APIs of the Zoom React Native Video SDK carry deprecation signals, according to the troubleshooting notes in the partner-built Zoom plugin for Claude. The notes say the crawled reference marks those signals on the annotation helper type and class pages. Two actions follow in the notes: treat the annotation helper APIs as version-sensitive, and verify their current support before adopting them for a new feature.